**On Claude Platform on AWS, who can read a session's conversation history? I thought `GetSession` only returned metadata.**

`GetSession` reaches much further than metadata. This IAM action authorizes `GET /v1/sessions/{id}`, the session's `/events` and `/events/stream` routes (the conversation history), its `/resources`, and its `/threads`, including each thread's own `/events` and `/stream`.

Four managed policies grant it. `AnthropicReadOnlyAccess`, `AnthropicInferenceAccess` and `AnthropicLimitedAccess` include it because their `Get*` wildcards match the name. `AnthropicSelfHostedEnvironmentAccess` grants `GetSession` explicitly. When you work out who can see what was said in a session or in one of its threads, include all four policies, plus any policy of your own that allows `aws-external-anthropic:GetSession`.